**Using the Task Board in the email agent demo**

The Task Board in the email agent demo (anthropics/claude-agent-sdk-demos) organizes tasks in three Kanban columns: To Do, In Progress and Done. Tasks reach it in two ways. A user can create one manually by asking the agent in plain language:

```
Create a task to review the quarterly report, high priority, due next Friday
```

The system can also extract action items from emails, so tasks appear automatically. Tasks on the board link back to their source emails.